**What happens when a user takes over a minute to confirm an MCP App download**

Claude lets a user take as long as they like with the **Download file** dialog that opens when an MCP App, the interactive UI of an MCP server, asks to save a file. The MCP Apps SDK is less patient: unless a `timeout` option says otherwise, it stops waiting for the result at 60 seconds. At that point the promise from `app.downloadFile` (`@modelcontextprotocol/ext-apps` 1.1.2 or later) rejects, even though the user may still be able to download. The error's message includes the text `Request timed out`.